# What each Claude Platform lever does to response time

Cost levers change how long a result takes, and the direction varies. The groups below use Anthropic's tests and published prices and speeds.

**Quicker and cheaper.** Asking Claude for shorter answers removed 39% of output tokens and about 13% of cost. A prompt audit against the current model saved 14% on both upgrades tested, improved quality on one, and needed fewer tool rounds. Neither lowered quality.

**Quicker and more expensive.** Fast mode delivers up to 2.5x higher output tokens per second at twice the standard token prices, with no quality cost.

**Neutral.** Tool search saved 45% with 500 tool definitions attached and 20% from deferring a GitHub MCP server's toolset, at no quality cost for tools a task never needs. Input trimming cut a small triage agent's bill a further 21% to 26%. Raising `max_tokens` to 64,000 saved nothing and did not raise cost per solved task, while solving up to 57 points more tasks on one coding benchmark and none more on another.

**Added waiting or calls.** The Batch API halves cost and returns results within 24 hours. Re-running failures at higher effort adds a second attempt on failed tasks and cost about 40% less than running everything at `high`, with an equal or slightly better pass rate. An advisor model added about 1.4 calls per coding attempt and cost about 2.1 times the model alone; its coding gain may be chance, and chart reading got worse.

**Parallel.** An orchestrator delegates to as many as 25 subagents at a time. With subagents one model down, it cost about a third less than its model alone at default effort, without measurable loss, on work exceeding one context window. Measure routine work first.